Every time a student submits homework to a coding-tutor site, the Rust handler builds a fresh Claude agent with the same name, model and system prompt. The developer wrote it that way on the assumption that an agent lasts only as long as one job.

In Managed Agents (beta) on Claude Platform, agents are persistent. An agent is created once and is afterwards referenced by its ID. With the Anthropic Rust SDK, `client.beta().agents().create(params).await?.id` returns that ID, and the site should keep it. Each submission then starts a session that points to the existing agent:

```rust
use anthropic::types::beta::sessions::SessionCreateParams;

let params = SessionCreateParams::builder()
    .agent(&agent_id)
    .environment_id(&environment_id)
    .build();
let session = client.beta().sessions().create(params).await?;
```

In this code `agent_id` and `environment_id` are values stored earlier. The handler no longer calls `agents().create(...)` at all.